Claude's memory tool (`memory_20250818`), available with models such as Claude Sonnet 4.6, is file-based. The memories that Claude writes are kept as files under the `/memories` directory. Its implementation is client-side: the developer's own code executes the memory operations that Claude requests through tool use. Because the tool runs on the client, the developer has full control over it.